A `modelSettings` entry in Claude Code managed settings lets Claude Desktop Code sessions on an LLM gateway use the full 1M tokens of a natively 1M model rather than compacting near 400K. The administrator adds one entry for each model version, on each device. New managed settings can replace Claude Desktop's policy, including the sandbox, so the change must follow the procedure "Add a key to Claude Code managed settings."